One to two weeks is the usual wait for unused subscription time to be refunded after some moves to the Claude Team plan, and the old plan may still show as active, in which case the user should cancel it in the store. That timing and that check apply when the Pro, Max or Ultra plan being upgraded was bought through Google Play, because Anthropic asks Google Play to carry out the cancellation and the refund.